An IT administrator supporting a legal department finds the team's completed contracts profile sitting in a cache folder, with nothing in the place where the tool now looks. She wonders whether the lawyers' answers can be carried over.

The cold-start-interview skill of the commercial-legal plugin in Anthropic's anthropics/claude-for-legal repository has a migration step for this. It applies when a populated CLAUDE.md, one with no `[PLACEHOLDER]` markers, exists at the old cache path but not at the config path:

```
~/.claude/plugins/cache/claude-for-legal/commercial-legal/*/CLAUDE.md
~/.claude/plugins/config/claude-for-legal/commercial-legal/CLAUDE.md
```

The first line is the cache path and the second is the config path. In that case the skill tells Claude to copy the file to the config path and show the user what was migrated. She triggers the skill with `/commercial-legal:cold-start-interview`.